`anthropic.BetaManagedAgentsAgentEvaluatedPermissionAsk` is the constant in the Anthropic Go SDK (beta namespace) that marks a Claude Managed Agents tool call as paused until the developer decides on it. Compare it with the `EvaluatedPermission` field of the event returned by `stream.Current()`. Two situations produce this value: `always_ask`, and `auto` when there is no determination.

```go
for stream.Next() {
    current := stream.Current()
    if current.EvaluatedPermission == anthropic.BetaManagedAgentsAgentEvaluatedPermissionAsk {
        // paused: send a tool confirmation for current.ID
    }
}
```

The field is available on the union event itself, so the check can come ahead of any type switch.